Loan modifications, construction contracts, purchase agreements, HOA (homeowners association) documents, insurance policies, mortgages and leases make up the seven document types that one Claude marketplace plugin says it can read for an AI agent. That plugin is Revalidata Contracts, subtitled "Revalidata – Contract Deadline Reader". The set of supported types is the claim of its own listing, found at claude.com/marketplace/plugins/prism-mcp.